Some organizations get Access Transparency, the Compliance API record of Anthropic staff viewing their content, without submitting a request. On Claude Platform, Claude Platform on AWS and Claude Models on Google Cloud (Anthropic managed), taking certain steps in a workspace activates it automatically for that workspace. The organizations that qualify for this path are those with Enterprise Frontier Safeguards or Enterprise Data Controls.